**Decision guide: which vendor document do you have?**

The vendor-ai-review skill in Anthropic's ai-governance-legal plugin (repository anthropics/claude-for-legal) has Claude confirm the document type after loading the team's practice profile and before reviewing any terms. What follows depends on what the user supplied.

**Nothing yet.** The skill tells Claude to ask for the actual contract language, meaning the AI addendum if there is one, or the main agreement with its AI provisions highlighted.

**Only an acceptable use policy.** According to the skill, this document says what the customer can't do with the vendor's AI. It leaves the commercial terms untouched: whether the vendor can train on the customer's data, what its liability is for AI errors, and whether it gives notice when the model changes. Claude is told to ask for the service agreement or AI addendum.

**A standalone AI agreement or AI addendum.** The skill regards this as the most structured input.

**Universal terms of service.** These can embed AI provisions, which the skill warns are often buried.

**A master agreement plus a DPA plus an AI addendum.** The skill describes this combination as common for serious enterprise AI vendors.

**A DPA but no AI addendum.** A DPA governs data protection obligations, while AI terms govern model-specific rights and risks. The skill holds that both need review and that its own review complements the DPA without replacing it. In this situation it adds an AI addendum gap check.

With usable terms in hand, the skill has Claude go through them one term at a time and compare them with the team's AI policy for consistency.